**At what point does a Java program hand a repo to a managed agent?**

The handover happens at session creation. A developer using the beta Claude Managed Agents API from Java creates the agent once, stores its ID, and supplies the GitHub repository when starting a session that needs it. That mount is called a session resource, and the call that receives it is `client.beta().sessions().create(...)`. The repository portion of the `SessionCreateParams` builder chain looks like this:

```java
.addResource(BetaManagedAgentsGitHubRepositoryResourceParams.builder()
    .url("https://github.com/org/billing")
    .mountPath("/workspace/billing")
    .authorizationToken("ghp_your_github_token")
    .build())
```